**Length of the IRC's Burkina Faso pilot**

The International Rescue Committee's (IRC) health data visualization pilot in Burkina Faso ran about six months from onboarding to active use, according to Anthropic's customer story. It was one of the pilots of an approach the IRC tried in 2025, when it deployed Claude Enterprise to frontline health staff and measurement specialists. Supported by an in-kind license from Anthropic, the pilot used Claude to create a customized visualization template, rendered as a single HTML file, from the Burkina Faso team's list of 15 core indicators.